To finish an upgrade of the `anthropic` Python SDK from 0.x to 1.x quickly, a developer on a news-digest app ran a project-wide replace: `.text` to `.text()`, and `await` before every `.parse()`. Unrelated code broke, including `block.text` on message content blocks, and one line ended up awaited twice.

Those edits belong only on values that demonstrably come from a `.with_raw_response.` call, the accessor that returns the HTTP response object. The reliable method is to start at each such call and follow its result through variables, return values and test fixtures, changing only what is done to that object. `.parse()` and `.text` on other objects stay as they are, `await` is added only for async clients, and nothing is awaited twice. Code built on `.with_streaming_response` needs no edits, because it is unchanged in 1.x.